# Reference Card: The Life Cycle of MCP Tunnel Credentials

An MCP tunnel on Claude Platform (research preview) relies on a tunnel token, certificates and private keys. This card follows them from storage to removal.

## Location

| Deployment | Setup flow | Where credentials are |
|---|---|---|
| Helm | Programmatic access | One Secret named after the release (for example `mcp-tunnel`), created by the setup component |
| Helm | No programmatic access | Secrets `mcp-tunnel-token` and `mcp-tunnel-cert`, created by the operator |
| Docker Compose | Programmatic | Keys and certificates in `data/`, token in `data/tunnel-token` |
| Docker Compose | Manual | Keys and certificates in `data/`, token in the shell environment |

## Protection

Private keys and tunnel tokens at rest fall under the organization's secrets-management practices. Alerts on warnings, errors and unusual traffic patterns in the tunnel stack's logs run alongside that protection.

## Rotation

The server certificate and the tunnel token are rotated on a regular schedule. Suspicion of compromise moves the rotation up to immediately. The same upkeep routine tracks new proxy releases and pins images by SHA-256 digest.

## Invalidation

Archiving a tunnel invalidates its token and detaches its domain. In a suspected breach, archiving follows two earlier steps: stopping the stack, then detaching the upstream MCP servers (the servers behind the tunnel) by removing them from Managed Agent sessions and leaving their URLs out of the `mcp_servers` block of Messages API requests. The archive action is available in the Claude Console's **MCP tunnels** list and over the API.

## Removal

On Helm, teardown finishes by deleting whichever Secrets apply. On Docker Compose it finishes with:

```bash
sudo rm -rf data
```